**Q: A colleague told me encoded MCP tool parameters arrive in `Mcp-ParamEncoded-{Name}`. Should my proxy watch for that header?**

No. That name was an alternative that SEP-2243 considered and rejected. SEP-2243 is the Model Context Protocol proposal (created 2026-02-04, status Final) for mirroring request fields into HTTP headers on the Streamable HTTP transport.

A dedicated name for encoded values would have removed in-band ambiguity, because the header name itself would announce the encoding. But it would have doubled the header namespace, made every intermediary check two names per parameter, and required a rule for conflicts when both appeared. The accepted design keeps encoded values in the ordinary header, wrapped in a marker:

```http
Mcp-Param-{Name}: =?base64?{value}?=
```

The SEP is a historical record, and the current MCP specification holds the authoritative requirements.